**`llm.bind(stop=[...])` and `XMLAgentOutputParser`**

`llm.bind(stop=[...])` tells the LLM when to stop generating in the LangChain XML agent from the Claude Cookbook's Python tutorial (March 14, 2024, langchain 0.1.11), where `llm` is a `ChatAnthropic` instance for `claude-opus-5-5`. The two stop strings are the closing tags of a tool input and of a final answer. `XMLAgentOutputParser` comes next and parses the agent's output. These are the last two stages of the agent's chain:

```python
from langchain.agents.output_parsers import XMLAgentOutputParser

llm.bind(stop=["</tool_input>", "</final_answer>"]) | XMLAgentOutputParser()
```